**Why a progress request in MCP needs more than the token**

Each request in the Model Context Protocol (MCP), version 2026-07-28, MUST carry the required `_meta` fields, and a request for progress updates is no exception. The abbreviated message below drops the request metadata `io.modelcontextprotocol/protocolVersion`, `io.modelcontextprotocol/clientInfo` and `io.modelcontextprotocol/clientCapabilities` to stay short:

```json
{"jsonrpc": "2.0", "id": 1, "method": "some_method", "params": {"_meta": {"progressToken": "abc123"}}}
```

What remains in `_meta` is the one field that asks the server to report progress, `progressToken`.